Engineering Spikes is a plugin that appears in the Claude marketplace on claude.com, at the address claude.com/marketplace/plugins/engineering-spikes. Its maker is credited as Lex from SigmaStudioz, a name given both in the plugin's description and in its "Made by" line. The listing also carries the label "Anthropic verified." The plugin's subject, as its name indicates, is the planning of engineering spikes.